**Connectors that must use self-authorizing file URLs with Claude**

If Claude calls your MCP server with no `Authorization` header, or your listing in the Connectors Directory says that the connector handles personal health data, file transfers can't reuse the tool call's header. Claude refuses targets (the objects that locate one file for upload or download) that ask for it with `credentials: "include"` in those two cases, and the refusal extends to some other connectors too. Give Claude a URL with its own authorization instead, for example a short-lived signature. The experimental `io.modelcontextprotocol/files` extension expresses this with the value `credentials: "omit"`.